Priya, a platform engineer, runs a gateway between her team and their models. She wants its models to appear in the list Claude Code opens with `/model`, but her list never changes, though `ANTHROPIC_BASE_URL` points at the gateway. Her shell profile still exports `CLAUDE_CODE_USE_BEDROCK=1` from an old project.

The feature she wants is Claude Code's gateway model discovery, enabled with `CLAUDE_CODE_ENABLE_GATEWAY_MODEL_DISCOVERY=1`, which queries the gateway's `/v1/models` endpoint at startup. It works only with gateways that speak the Anthropic Messages format. Setting any `CLAUDE_CODE_USE_*` provider variable switches it off, and having `ANTHROPIC_BASE_URL` set as well doesn't change that. Discovery also stays idle when `ANTHROPIC_BASE_URL` is unset or targets `api.anthropic.com`.

Priya removes the Bedrock variable, keeps `ANTHROPIC_BASE_URL` aimed at her Anthropic Messages gateway, and restarts Claude Code.